A migration from SQL, a schema review, the design of a data model, and a performance issue traced to a schema problem are all cases for the same skill in the MongoDB Atlas (Managed MCP) plugin, listed in the Claude marketplace. That skill deals with patterns and anti-patterns in MongoDB schema design, and it goes by the name `mongodb-schema-design`.